**Q: I heard the campaign-plan skill won't set KPI targets unless you've hooked up an analytics tool. True?**

A: That's mistaken. The Success Metrics section is a regular part of the brief from the campaign-plan skill in Anthropic's Marketing plugin. It defines KPIs (key performance indicators) aligned to the campaign objective: a primary KPI with a target number and 3-5 secondary KPIs. The section also says how each metric will be tracked and recommends a reporting cadence.

An analytics connection adds to this rather than unlocking it. If a product analytics tool is connected, the skill tells Claude to reference any available historical performance benchmarks to inform the targets.